**Glossary: five terms in the Python async tool loop**

These terms describe Anthropic's example Python program for async tools on the Claude Messages API, which is based on the tutorial "Build an async tool loop". Its slow tool is `run_tests`.

**Running result.** A `tool_result` with `status: "running"`. When Claude calls `run_tests`, the program starts the tests and sends one immediately. A quick tool gets its final result immediately instead, whether or not tests are in progress.

**Late result.** A further `tool_result` for a call that already had a running result. Whenever the program answers calls, it puts any late results that are ready into the same message.

**Hold.** Leaving Claude's call to the wait tool, `wait`, unanswered. The program holds only when `wait` is the sole call and some call is running. The hold lasts until a running call finishes or the time limit passes, and then the wait answer and the late results go out together. If nothing is running, `wait` is answered at once. If another tool is called beside it, all calls are answered at once, since a hold would postpone that tool's first result.

**Ended turn.** A response with a `stop_reason` of `end_turn` and no tool call. With nothing running, the program finishes. With a call running, it allows up to 30 minutes for one to finish and sends the late results; it quits only when none finishes in that window.

**Stored response.** A response that has been added to `messages`. The program stores one only after each of its calls has a result, so an error mid-hold can't leave a call unanswered. A held wait call is thus absent from `messages` when the loop stops, and cleanup has no answer to write for it.